**I typed `archive(vault_id: vault.id)` out of habit from updating credentials. Is that how vault archiving is called in the Ruby SDK for Claude Managed Agents?**

Drop the keyword. Archiving a vault, the store that holds MCP server credentials, takes the vault's ID as a plain positional argument on the beta `vaults` namespace:

```ruby
client.beta.vaults.archive(vault.id)
```

The `vault_id:` keyword you remember comes from `client.beta.vaults.credentials.update`. There the object being changed is a credential, so `credential.id` takes the first position and the vault is named as its parent. With `archive`, the vault is the object being acted on, and its ID comes first. That ID is the value returned by `client.beta.vaults.create`, which looks like `"vlt_01ABC..."`.